**Each support ticket in our Rails app is its own chat with Claude. Must I construct a fresh `Anthropic::Client` per ticket to give tracing a different conversation ID?**

You don't need to. The Anthropic Ruby SDK takes the OpenTelemetry `conversation_id` on the request itself, so a single client can send a different value with each call. The value is nested two levels deep: `request_options:` holds `open_telemetry:`, which holds `conversation_id:`.

```ruby
message = client.messages.create(
  model: "claude-opus-5-6",
  max_tokens: 1024,
  messages: [{role: "user", content: "Hello, Claude"}],
  request_options: {open_telemetry: {conversation_id: "conv_42"}}
)
```

Replace `"conv_42"` with the identifier for the ticket being handled. Note that `request_options:` is an argument of `client.messages.create`, alongside `model:`, `max_tokens:` and `messages:`, and the ID does not go at that outer level.